# How to set a workspace rate-limit override with curl

This procedure uses Set Workspace Rate Limits, a beta organization endpoint of the Claude API that changes the rate-limit overrides of one group in a workspace.

**1. Collect the two IDs.** The URL needs `workspace_id`, the workspace's ID, and `rate_limit_id`, the `id` of the organization's rate-limit entry you are overriding. Both are strings.

**2. Build the body.** Send a `limits` array of `BetaWorkspaceRateLimitUpdateValue` objects. Each object has a `type`, which names the limiter, and a `value`. The array needs at least 1 item and accepts no more than 16.

**3. Choose each value.** An integer from 0 to 9007199254740991 sets the workspace override for that type. Passing `null` removes the override, and the workspace falls back to the organization limit.

**4. Send the request.** The `anthropic-version` header is optional.

```bash
curl https://api.anthropic.com/v1/organizations/workspaces/$WORKSPACE_ID/rate_limits/$RATE_LIMIT_ID \
    -H 'Content-Type: application/json' \
    -H 'anthropic-version: 2026-10-21' \
    -H "Authorization: Bearer $ANTHROPIC_API_KEY" \
    -d '{"limits": [{"type": "fast_itpmca", "value": 0}]}'
```

**5. Read the result.** The response is a `BetaWorkspaceRateLimit` object: the targeted group's entry with your request applied. Its shape matches what `GET /v1/organizations/workspaces/{workspace_id}/rate_limits` returns. An example 200 response, with placeholder values:

```json
{
  "group": {"id": "id", "display_name": "display_name", "type": "model_group"},
  "limits": [
    {"org_limit": 0, "source": {"type": "workspace"}, "type": "type", "value": 0}
  ],
  "models": ["string"],
  "rate_limit_id": "rate_limit_id",
  "type": "workspace_rate_limit",
  "workspace_id": "workspace_id"
}
```